**Q: I'm generating the server certificate for an MCP tunnel proxy. What goes in the SAN, and where do I look it up?**

The SAN (subject alternative name) uses the tunnel domain, which has the form `abcd1234.tunnel.anthropic.com` and appears on the tunnel's detail page in the Claude Console. That same domain is the value of the proxy's `tunnel_domain` setting. While the page is open, also copy the tunnel ID, which starts with `tnl_`. Both values are needed on either deploy path, Helm or Docker Compose, with or without programmatic access. The other values you collect depend on which of those credential modes you chose. MCP tunnels on Claude Platform are in research preview.